Restarting the container will not deliver a new credential to a self-hosted Claude Managed Agents server on Docker Compose, as `.env` isn't read again on a restart. Use `docker compose up -d` instead. Reserve this route for credentials: overriding a settings-file setting with a variable, when the documentation hasn't called for it, can make `docker compose up` fail and leave the server down if the file depends on that setting. The value goes in `.env`, and the name must also be listed under `environment:` in the `cma-server` service of `docker-compose.yml`.